Samir administers the gateway that his company's Claude Code traffic passes through. He wanted to route some of that traffic to the company's AWS-based Claude access, and he wanted to know what happens when one provider replies that it does not have the requested model.

Claude Code 2.1.198 made two gateway changes that answer him. It added Claude Platform on AWS as an upstream provider, meaning a provider that the gateway sends requests on to. The changelog gives its identifier as `anthropicAws`.

The release also changed failover. The gateway has a failover chain, the sequence of upstreams it moves through, and from 2.1.198 a model-not-found response advances that chain. If one of Samir's upstreams reports that a model is not found, the gateway moves on to the next entry. Both changes require version 2.1.198 or later.